**Max size of one Claude batch?**

A single Message Batch, the group of Messages requests submitted together to Claude's Message Batches API, holds at most 100,000 requests or 256 MB. Whichever limit you reach first is the one that applies. With short requests the count of 100,000 can be the ceiling, while large requests can hit 256 MB well before that count. Check both numbers when assembling a job. A workload of 250,000 requests, for instance, needs at least three batches, and more than three if any batch would exceed 256 MB.